Is streaming decided when a Claude tool runner is built, or when it is read? For the beta tool runner, it depends on the SDK. In C#, Java and Ruby the decision comes at reading time: the runner is created with no stream setting, and you call `Streaming()` in C#, `streaming()` in Java or `each_streaming` in Ruby. Python and TypeScript settle it earlier, as an argument to the creation call, spelled `stream=True` in Python and `stream: true` in TypeScript.